**Q: What `inferenceProvider` value selects the Anthropic-managed Google Cloud option in Claude Desktop?**

The value is `anthropicGoogleCloud`. The provider's full name is Claude Models on Google Cloud (Anthropic managed), and Claude Desktop v19.9903.0 (2026-12-10) added it as an inference provider for third-party (3P) deployments. Configure these keys together:

- `inferenceProvider`, set to `anthropicGoogleCloud`
- `inferenceAnthropicGoogleCloudProjectId`
- `inferenceAnthropicGoogleCloudWorkspaceId`

Have your project ID and workspace ID ready for the second and third keys. The same release added a separate provider, Claude Platform on AWS, whose value is `anthropicAws` and whose keys are different, so take care not to mix the two sets.